**Q: Most Claude batches finish within an hour, so can I just sleep for an hour in Python and then read the results?**

Poll the status instead. Most Message Batches do complete within 1 hour, but the maximum is 24 hours, so a fixed wait doesn't tell you that yours is done. Call `client.messages.batches.retrieve()` in a `while True` loop, break when `processing_status` equals `"ended"`, and sleep otherwise:

```python
import time

while True:
    batch = client.messages.batches.retrieve(batch.id)
    if batch.processing_status == "ended":
        break
    time.sleep(10)
```

The 10-second pause matches Anthropic's end-to-end example for the Python SDK. That example calls `client.messages.batches.results(batch.id)` only after the loop has exited.